Players of a text adventure type a new command every few seconds. The game's Go server sends Claude the same long world description each time as the system prompt, the standing instructions that accompany a request. The developer wants the shortest correct way to have that text reused.

This is a job for prompt caching on the Claude API. With the Anthropic Go SDK, the world description goes in a text block inside `System`, and the helper `anthropic.NewCacheControlEphemeralParam()` marks it for caching:

```go
System: []anthropic.TextBlockParam{{
    Text:         longSystemPrompt,
    CacheControl: anthropic.NewCacheControlEphemeralParam(),
}},
```

The helper takes no arguments and applies the default TTL (time to live, the lifetime of the cache entry), which is 5 minutes. Commands that arrive seconds apart fall well inside that window, so the default suits this game.